`kubectl` and `docker compose logs` provide the connection check for a Claude Enterprise MCP tunnel. On Helm, the first command lists the gateway pods, each of which should show `2/2` under `READY`, and the second filters the tunnel client's log:

```bash
kubectl -n mcp-tunnel get pods -l app.kubernetes.io/component=gateway
kubectl -n mcp-tunnel logs -l app.kubernetes.io/component=gateway -c tunnel-client --prefix --tail=-1 |
  grep -E "relay authenticated|at capacity"
```

Docker Compose needs a single command, run in the deployment directory:

```bash
docker compose logs tunnel-client | grep -E "relay authenticated|at capacity"
```